**Troubleshooting: a nested organization call rejects two positional IDs (Anthropic Python SDK)**

**Symptom.** A call such as this one fails in Python:

```python
client.organization.rbac_groups.members.remove(rbac_group_id, user_id)
```

**Cause.** The signature is `remove(user_id, *, rbac_group_id)`. Arguments after the `*` are keyword-only. The URL, DELETE /v1/organizations/rbac_groups/{rbac_group_id}/members/{user_id}, puts the group first, but the method takes the user positionally and the group by name.

**Fix.** Pass the child identifier first and name the parent. The plugin methods that address a single child work the same way:

```python
org = client.organization
org.rbac_groups.members.remove(user_id, rbac_group_id=rbac_group_id)
org.plugins.versions.retrieve(version, plugin_id=plugin_id)
org.plugins.versions.download(version, plugin_id=plugin_id)
org.plugins.installation_settings.update(target, plugin_id=plugin_id, **params)
org.plugins.installation_settings.remove(target, plugin_id=plugin_id)
```

In order, these return `DeletedRBACGroupMember`, `PluginVersion`, `BinaryAPIResponse`, `PluginInstallationSetting` and `DeletedPluginInstallationSetting`. The download reads GET /v1/organizations/plugins/{plugin_id}/versions/{version}/content. The two installation setting calls use POST and DELETE on /v1/organizations/plugins/{plugin_id}/installation_settings/{target}.

**Why neighboring calls accept a positional parent.** Methods that act on a whole collection have only the parent ID in their path, and it comes first. For RBAC (role-based access control) groups, `members.list(rbac_group_id, **params)` returns `SyncPageCursor[RBACGroupMember]` and `members.add(rbac_group_id, **params)` returns `RBACGroupMember`, through GET and POST on /v1/organizations/rbac_groups/{rbac_group_id}/members. For plugins, `versions.create(plugin_id, **params)` sends a POST to /v1/organizations/plugins/{plugin_id}/versions and returns `PluginVersion`, `versions.list(plugin_id, **params)` returns `SyncPageCursor[PluginVersion]`, and `installation_settings.list(plugin_id, **params)` returns `SyncPageCursor[PluginInstallationSetting]`. Copying the style of `add` into `remove` is one way to produce the failing call.